`closed`, a `HashSet<string>` in a C# event loop for Claude Managed Agents (beta), records the custom tool calls that already have a result. Each `BetaManagedAgentsUserCustomToolResultEvent` adds its `CustomToolUseID` to the set and removes that ID from `approved`, the dictionary of allowed calls waiting to run. The custom tool case then skips any ID in the set. It is needed because the server's result can reach the stream before the call does.

```csharp
HashSet<string> closed = [];

case BetaManagedAgentsAgentCustomToolUseEvent call when !closed.Contains(call.ID):
    // handle by permission
    break;
case BetaManagedAgentsUserCustomToolResultEvent result:
    approved.Remove(result.CustomToolUseID);
    closed.Add(result.CustomToolUseID);
    break;
```